**Is there a running total of risk detection spend for admins?**

*Admin here. I'm picturing a live meter that ticks up while checks run on our self-hosted Claude Managed Agents server. Where do I find it?*

What administrators get is the cost of the most recent finished check. Open the **Risk detection** page, and it displays the cost of the last check that completed. Read that figure as the cost of one check, so a check still in progress is not what it describes. The first check reviews sessions from the last 28 days, and later daily checks review only new and changed sessions, so keep in mind which kind of check produced the number. The actual bill for the Claude Haiku 5.5 calls comes from your server's inference provider.